**Update Bundle, Update Bundle Plugins and Update Bundle Repositories: shared rules**

Update Bundle, Update Bundle Plugins and Update Bundle Repositories are three endpoints in the Claude Tag beta organization API that modify a Bundle.

```
POST /v1/organizations/claude_tag/bundles/{bundle_id}
POST /v1/organizations/claude_tag/bundles/{bundle_id}/plugins
POST /v1/organizations/claude_tag/bundles/{bundle_id}/repositories
```

They share two rules. When two updates are sent, the later of the two wins. Also, some Bundles are managed in claude.ai, and updating one of those through any of these endpoints returns 400.